**Q: A colleague mentioned "Fable" in Claude Code. What is that, and why might my older install not have it?**

Your colleague means Claude Fable 5, a model introduced with Claude Code 2.1.170 on June 9, 2026. Anthropic described Claude Fable 5 as a Mythos-class model that it had made safe for general use, and said that its capabilities exceeded those of any model Anthropic had made generally available up to that point.

Access depended on the Claude Code version: users had to update to 2.1.170 to get Claude Fable 5. Check what you have installed, and update if the number is lower:

```
claude --version
claude update
```